Bounding boxes in `fields.json`, the file that the research-agent PDF skill in anthropics/claude-agent-sdk-demos uses for non-fillable forms, are four-number lists in the order [left, top, right, bottom]. A field has one box for its label and one for its text entry area, and the skill's FORMS.md says that these two should not overlap. In its "Last name" example, the label box ends at 95 and the entry box begins at 100:

```
"label_bounding_box": [30, 125, 95, 142],
"entry_bounding_box": [100, 125, 280, 142],
```